An analyst tool lets Claude launch a long database export in the background. Its developer worries about one failure: the Claude API is overloaded for a short while, a request fails, and his whole program exits while the export is still going.

His program is an async tool loop, which calls the Messages API directly while a slow tool runs in the background. The setting that helps is the retry count on the Anthropic SDK client. By default the client retries a failed request 2 times. In Python he raises that to 10 when he creates the client:

```python
import anthropic

client = anthropic.Anthropic(max_retries=10)
```

With up to 10 retries, a short API overload doesn't end the loop while a call is running. Anthropic's async tool loop tutorial uses this same value for that reason.